A pottery studio described its kiln-scheduling function to an agent and expected the function to fire by itself. The agent asks for it, and nothing happens on the studio's computer.

In Claude Managed Agents (beta, header `managed-agents-2026-04-01`), a custom tool is run by the client's own code. The agent's request arrives as an `agent.custom_tool_use` event with three useful values: `name` identifies the tool, `id` identifies this call, and `input` holds the arguments. The Python client hands `event.input` to its function, then returns `event.id` with the outcome:

```python
text = schedule_kiln(event.input)
client.beta.sessions.events.send(
    session_id,
    events=[{
        "type": "user.custom_tool_result",
        "custom_tool_use_id": event.id,
        "content": [{"type": "text", "text": text}],
        "is_error": False,
    }],
)
```

The call stays open until a result arrives, so a failure needs one too. Code like this, which skips the call's permission outcome, suits only tools on `always_allow`.